During an incident, an engineer pastes a log into an operations chat assistant while a health check is still in progress. One line of the log reads "health check: OK". The developer thinks this is safe, since the application delivers results only in `tool_result` blocks.

The health check is an async tool on the Claude Messages API, answered with `status: "running"` until its real result is ready. While such a call is running, outside text in a `user` message is sometimes treated by Claude as that call's result, even when real results always come in `tool_result` blocks. A log that a user pastes and a message that the application relays can both have this effect. How Claude reads that text can't be relied on to hold back a risky step such as a deploy. The deploy function needs to check a record filled by the health-check system itself.